The quote-build skill in Anthropic's Claude for Manufacturing plugin prices make-to-order jobs from an intake form, the structured record of a customer's request produced by the `customer-inquiry-intake` skill. Its first workflow step tells Claude to refuse any line item that has no quantity or no material. The refusal covers only those lines: Claude is to quote the rest and list what is blocked and why. The skill illustrates the rule by saying that "a 40-line RFQ with one underspecified item produces 39 prices and one question, not silence."